`WaitForMcpServers` is the tool Claude uses in Claude Code to wait for a still-connecting MCP (Model Context Protocol) server when tool search, the default, isn't in use. Configurations without tool search include these two:

- the setting `ENABLE_TOOL_SEARCH=false`
- a model earlier than Claude Opus 4.5, Claude Sonnet 4.5, and Claude Haiku 4.5 on Google Cloud's Agent Platform

With tool search on, the wait happens inside the `ToolSearch` call.